**A short glossary of loop terms in Claude API tool use**

*Round trip.* The exchange that a tool call adds to a conversation: Claude requests an operation, the operation runs, and its result returns to Claude. Each call costs at least one extra round trip. When the task is light, that overhead can outweigh the work the call was meant to do.

*Trained-in schema.* A tool definition that Anthropic publishes and that Claude has been optimized to use. The tools `bash`, `text_editor`, `memory`, `computer` and `browser` have such schemas, which is why Claude calls them reliably. The term describes the interface only. These are client tools, so the developer's application still executes every call.

*Server-side loop.* The cycle that server-executed tools such as `web_search` and `code_execution` run inside Anthropic's infrastructure. Claude issues a search, reads what came back and decides whether another search is needed, and the application takes no part. One request can therefore cover several searches or code executions.

*Iteration limit.* The cap on the server-side loop. It bounds how far the loop goes within one request.

*Paused turn.* A response with `stop_reason: "pause_turn"`. The API returns this value instead of `"end_turn"` when Claude reaches the iteration limit while it is still iterating. The work is unfinished, so the content should not be delivered as a final answer.

*Continuation.* The request that follows a paused turn. The application sends the conversation again and includes the paused response in it, so that Claude can carry on from the point where it stopped.